# Two meters: tokens and time under async tools

Async tools are a setting of Claude Managed Agents (beta, header `managed-agents-2026-04-01`) that lets an agent go on working and answering messages while its tool calls run. The agent makes those calls from short scripts that it writes. The setting can add cost on two meters, one for tokens and one for session runtime.

**The token meter.** The server gives the agent a pair of tools: one starts a script, and the other waits. Both definitions count toward the input tokens of each model request in the session. Scripts can also raise the number of requests. Whenever a script gives output, the agent can read that output in a new model request, and that request carries the two definitions again.

**The time meter.** Session runtime follows the session's status, not how busy the agent looks. It accrues while the session is `running`, and that includes stretches in which the agent does nothing but wait for a script or for a call that the server runs. A call that waits on the client is different. Once nothing else runs and the session is idle, that call accrues no runtime. The condition matters: if other work continues, the session stays `running` and the meter keeps going, even though one call is waiting on the client.

**After a stop.** A model refusal or an error can stop the agent while its scripts stay open. Runtime then accrues for as long as those scripts work. It can also accrue while the server has paused the scripts, so a pause isn't proof that the time meter has stopped.